Lena maintains a small HTTP wrapper that her agency's projects share. She is adding a function that fetches the list of skills from the Claude API and has to decide which extra request headers the function should let callers set.

The List Skills endpoint, `GET /v1/skills`, accepts two headers, `anthropic-version` and `anthropic-workspace-id`. Both take a string and both are optional, so Lena can model each as an optional string argument.

A request to the Claude API can carry the version header next to the credentials:

```bash
curl https://api.anthropic.com/v1/skills \
    -H 'anthropic-version: 2026-10-21' \
    -H "Authorization: Bearer $ANTHROPIC_API_KEY"
```

The workspace header appears in the example request for Claude Platform on AWS, where it is written as `-H "anthropic-workspace-id: $ANTHROPIC_AWS_WORKSPACE_ID"` and sent together with `anthropic-version`.